**Q: My MCPB server is nearly done. What should I verify on the security side before release?**

The security reference of the `build-mcpb` skill, in Anthropic's `mcp-server-dev` plugin, ends with a pre-shipping checklist for local MCP servers. It has six items:

1. Every path parameter goes through a containment check, which confirms the resolved path stays inside the allowed root.
2. The code contains no `exec()` or `shell=True`, and uses only `execFile` or an array argv.
3. Write and delete tools are split from read tools, and the `readOnlyHint` and `destructiveHint` annotations are set.
4. File reads, listing lengths and search results have size caps.
5. Secrets are never logged or returned in tool results.
6. The server has been tested with adversarial inputs: `../../etc/passwd`, `; rm -rf ~` and a 10GB file.